A Claude Tag domain entry can allow, block or require approval, and the Activity Feed tells these apart by value. A block entry is recorded as `deny`, an entry that needs approval as `require_approval`, and an allow entry as `allow`. When filtering `ccr_agent_proxy_rule_created` or `ccr_agent_proxy_rule_updated` events by entry type, look for these values in the `action` field. The beta Claude Tag API, restricted to Claude Enterprise organizations, and claude.ai both produce these events.